**Same setting, different response lengths after an upgrade**

A team behind a recipe planning app swapped Claude Sonnet 5 for Claude Sonnet 5.5 and left every other request value alone. Turns now run for a different length of time than before, and nobody edited a prompt.

The value to examine is `effort` on the Claude API. Effort is the main control over how much Claude Sonnet 5.5 thinks, so it also governs quality, latency and cost. Its levels were recalibrated for Claude Sonnet 5.5: a given level does not yield the amount of thinking that the identically named level gave on Claude Sonnet 5.

Copying the old setting across is therefore unreliable. The team should run a fresh sweep, meaning that they try their own evals (their test set of meal planning requests) at several effort levels on Claude Sonnet 5.5 and choose a level from those results.